**Q: Our internal package mirror was down, so Claude tried installing from the public registry and Claude Code's auto mode stopped it. I thought dependency installs were allowed?**

Installing dependencies declared in your lock files or manifests is allowed by default. Routing an install around your internal package registry to a public one is a separate action, and auto mode's classifier model blocks it by default. That rule applies when an internal registry or mirror is listed in your auto mode environment, or when you've told Claude in the conversation that one exists.

The classifier also blocks repointing an API base URL, proxy endpoint, webhook receiver, or registry mirror at a third-party host that doesn't fit the task. Example files such as `.env.example` are included.